# The sandbox credentials file in Linked billing

An agent in a sandbox is code that a developer doesn't fully control. Linked billing, a beta feature of Claude Platform OAuth, limits the damage such code can do: the agent calls the Claude API with one customer's OAuth access token, which can bill that customer and no other. Access tokens expire, so a refreshed one has to reach the agent, and a small file can carry it.

**Route.** The developer's back end refreshes the token and sends it to code inside the sandbox. The developer builds the channel between the two. The receiving code runs as the agent's user.

**Location and permissions.** The file sits at `<config_dir>/credentials/<profile>.json`. The `credentials` directory has mode `0700`, and the file has mode `0600`.

**Contents.** The JSON has three fields, shown here as the Python dictionary that produces them:

```python
body = {"type": "oauth_token", "access_token": token, "expires_at": expires_at}
```

A token qualifies for writing only if it has more than 30 seconds left before its `expires_at`.

**Replacement.** The writer never edits the existing file. It creates a complete new file in the same directory and renames it over the old one, so the agent never reads a partly written file. In Python, four calls do the work in order:

1. `credentials_dir.mkdir(mode=0o700, parents=True, exist_ok=True)` creates the directory if it is missing.
2. `tempfile.mkstemp(dir=credentials_dir)` opens a temporary file with mode `0600`.
3. `json.dump(body, temporary_file)` writes the three fields.
4. `os.replace(temporary_path, credentials_dir / f"{profile}.json")` performs the rename.